Predictability matters when a model's output feeds the next step of an automated pipeline or when specific fields must be pulled from text. Claude Sonnet 5 generally performs better in such settings on the Claude API, as it does in integrations with carefully tuned prompts. The reason is its more literal instruction following: it neither generalizes an instruction silently nor adds requests that nobody made, and the upside of that behavior is precision.